**Design note: a user profile table fed from Google Cloud**

*Goal.* Show an organization's user profiles in a flat table, using Anthropic's beta List User Profiles endpoint on Google Cloud (Anthropic managed).

*Data source.* The call goes to `claude.googleapis.com`. The URL contains the Google Cloud project and the `global` location, and ends with `/invoke/v1/user_profiles`. Authentication uses an application default access token printed by `gcloud`:

```bash
curl https://claude.googleapis.com/v1/projects/$ANTHROPIC_GOOGLE_CLOUD_PROJECT/locations/global/claudeOrganization/invoke/v1/user_profiles \
    -H 'anthropic-version: 2026-10-21' \
    -H "Authorization: Bearer $(gcloud auth application-default print-access-token)"
```

*Top-level columns.* The endpoint's example response gives the field names to plan around. A profile there has `type` set to `"user_profile"` and the `id` `uprof_011CZkZCu8hGbp5mYRQgUmz9`. Plain values that map directly to columns are `name`, `access_type` (the example shows `"application"`), `enforcement_status`, `created_at` and `updated_at`. `enforcement_actions` appears as an empty array, while `metadata` and `policy_attestations` appear as empty objects, so the table stores these three as raw JSON.

*Nested columns.* Two objects need flattening:

- `external_user_details` supplies seven columns: `reference_id`, `account_status`, `entity_type`, `country`, `onboarded_at`, `email_hash` and `name_hash`.
- `programs` has two keys, `cyber` and `efs`. Under `cyber` are `status`, `requirements` and `tiers`.

*Null handling.* In the example, `email_hash`, `name_hash`, `programs.cyber.requirements` and `programs.efs` are all `null`, so those columns must accept an empty value. The paths to extract look like this:

```bash
jq '.data[] | [.id, .name, .external_user_details.reference_id, .programs.cyber.status]'
```

Applied to the example profile, the filter yields its `id`, `"Example User"`, `"user_12345"` and `"active"`.